The Claude Console page at platform.claude.com/settings/capabilities lets an administrator disable the web search tool for the whole organization or restrict the domains that it searches. Web search is enabled unless an administrator has turned it off. Once it is disabled, any Messages API request that includes the tool fails as a whole with a 400 `invalid_request_error` saying that web search is not enabled. The failure is not reported as an error code inside a search result.